**Q: I just installed the commerce-builder plugin for Claude Code and noticed a skill called `commerce-merchant-operations`. What is it for, and when would it come up?**

That skill, from the GitHub repository anthropics/commerce-agents, describes the repository's reference merchant agent. It covers the agent's flows, staged changes and host approval, metrics drawn from tool results, the analysis delegate, store memory, components and marketplace rules. It is meant to load when you are building or reviewing an agent for the people who operate a store, a property, a subscriber base or a venue. Skills in commerce-builder load when a conversation matches their description, so work on an operator-facing agent of that kind is what brings this one in.